The draft-content skill in Anthropic's marketing plugin (repository anthropics/knowledge-work-plugins) defines what landing page copy should contain. It calls for a headline and subheadline, hero section copy, and value propositions written as 3-4 benefit-driven bullets or sections. A social proof placeholder suggests where a testimonial or stat should go. The copy also has primary and secondary CTAs (calls to action) and suggestions for an FAQ section, and for SEO Claude suggests a meta title and meta description.